**Worked example: two kinds of primary endpoint**

Suppose two investigators each draft a protocol from FDA-Clinical-Protocol-Template.md, the template in the clinical-trial-protocol skill of Anthropic's anthropics/healthcare repository. Trial A has a dichotomous primary outcome, recorded once per participant as an event or no event. Trial B has a continuous primary outcome on an interval scale, measured repeatedly.

**Sample size assumptions (Section 9.2).** Investigator A supplies an assumed event rate for each study arm. Investigator B supplies a mean and variance for each arm instead. Both justify and reference their figures with historical data as much as possible. Each also names the statistical method used to calculate the sample size and provides a reference for that method and for any software utilized.

**Describing the endpoint (Section 9.4.2).** Both define the measurement or observation, and describe how it is calculated if that is not readily apparent. The template's scale types are nominal/binary/categorical, ordinal and interval, and it distinguishes a single endpoint/summary measure from a repeated measure. Investigator A therefore records a binary scale and a single endpoint, while Investigator B records an interval scale and a repeated measure. Should either trial have more than one endpoint, the statistical approach for endpoints sharing the same analytic issues can be described as a group.

**Defining who counts for safety (Section 9.3).** Either protocol may include a Safety Analysis Dataset, meaning the subset of participants for whom safety analyses will be conducted. The template's example of that subset is participants who took at least one dose of study intervention. This differs in definition from the Intention-to-Treat (ITT) Analysis Dataset, which comprises all randomized participants.